Only one situation makes a field mandatory when you describe an end customer to the Claude API: a customer who buys API access from you must be marked with `access_type` set to `passthrough`. You may otherwise send or skip `name`, `metadata`, and the `external_user_details` fields (`entity_type`, `country`, `reference_id`, `onboarded_at`, `account_status`, `name_hash`, `email_hash`). Whatever you include must be free of protected health information (PHI), as this API isn't HIPAA-eligible. These details make up the body of `POST /v1/user_profiles`, the request that creates a user profile.